**iManage or NetDocuments as the data source for a Claude Cowork review**

The iManage or NetDocuments connector lets Claude Cowork pull data directly from the matter system during an outside counsel review, which examines an external law firm's billing and budgets. The benefit is coverage. Because Claude draws on the matter system itself, the review takes in every matter and invoice, not just the ones that made it into a spreadsheet.